# Worked example: seven blocks, one handover

A streamed request to `claude-fable-5` used server-side fallback, the beta (`server-side-fallback-2026-07-01`) that retries a refusal on another model on the Claude API and on Claude Models on Google Cloud (Anthropic managed). The model declined partway through, and `claude-opus-4-8` continued on the same stream. A `fallback` block marks the handover. Before the assistant turn goes into the next request, each block needs a verdict based on its type and its position relative to the last `fallback` block.

| # | Block | Verdict | Reason |
| --- | --- | --- | --- |
| 1 | `thinking` | Drop | It precedes the handover |
| 2 | `text` | Keep | Text is always kept |
| 3 | `tool_use` | Drop | It precedes the handover |
| 4 | `connector_text` | Drop | It precedes the handover |
| 5 | `fallback` | Keep in place | It must not move |
| 6 | `thinking` | Keep | It follows the handover |
| 7 | `text` | Keep | It follows the handover |

The turn that is sent back consists of blocks 2, 5, 6 and 7 in that order. Because block 3 is gone, the next request includes no `tool_result` for it. Block 4 is the kind of block that carries the text some responses have between tool calls. A `redacted_thinking` block in position 1 would be dropped as well.

Had block 3 been `server_tool_use`, it would stay along with its result, and it would be dropped only if it had no result.

Block 5 matters because the API validates surrounding thinking by where that block sits. A request carrying thinking from both sides is rejected when the block is absent or relocated.

These edits are needed only after a mid-stream refusal. With Resumable Messages enabled, different rules decide which blocks stay in `content`.